Beatriz runs a coding bootcamp lab where students use Claude Code on exercise repositories. Some of them keep relocating their sessions into unrelated folders, and her reminders on the whiteboard haven't helped.

The students are using `/cd <path>`, which moves a session to a different primary working directory while keeping the conversation. A move changes more than the location: Claude Code loads the new directory's `CLAUDE.md` and applies its project configuration, including its permission rules, hooks, skills, and subagents.

`Cd` permission rules are the control for this. They restrict or disable the targets of the `/cd` command in Claude Code. Beatriz can use them to limit which directories a session may move to, or to disable `/cd` targets so that sessions aren't moved with that command.